**A shell script for Claude vision with no encoding command**

Fetch a JPEG with `curl`, then ask Claude Opus 5.6 about it: the script below has those two steps and nothing between them. A `base64` image source normally needs encoded text in `data`, but the `ant` CLI produces that text from the binary file automatically. The trigger is the `@` prefix in front of the path.

```bash
curl -sSo vision-example.jpg \
  https://platform.claude.com/docs/images/vision-example.jpg

ant messages create <<'YAML'
model: claude-opus-5-6
max_tokens: 1024
messages:
  - role: user
    content:
      - type: image
        source:
          type: base64
          media_type: image/jpeg
          data: "@./vision-example.jpg"
      - type: text
        text: Describe this picture in one sentence.
YAML
```